**Marketplace sources in Claude Code**

A marketplace source is an object that tells Claude Code where to fetch a `marketplace.json`, the file that defines a plugin marketplace. It is created in one of three ways. `claude plugin marketplace add` builds it from the string you pass. In the `extraKnownMarketplaces` setting, you write it by hand as the `source` object. Administrators write sources in two policy lists: `strictKnownMarketplaces`, the allowlist, and `blockedMarketplaces`, the blocklist.

```bash
claude plugin marketplace add owner/repo
```